# Timeline: agent features in the Anthropic TypeScript SDK, summer 2026

Five consecutive feature releases of the Anthropic TypeScript SDK, published between 2026-06-30 and 2026-07-22, extended what TypeScript developers could do with agents, memory and MCP (Model Context Protocol).

**2026-06-30, version 0.109.0.** Claude Managed Agents (CMA) gained five capabilities: event delta streaming, agent overrides, reverse pagination, vault credential injection scoping, and webhook events for agents and deployments.

**2026-07-02, version 0.110.0.** The SDK added the `agent-memory-2026-07-22` beta header. CMA Memory itself was older, having entered the SDK as a public beta in 0.91.0 on 2026-04-23.

**2026-07-10, version 0.111.0.** Support for dreaming appeared.

**2026-07-16, version 0.112.0.** This release's feature was support for MCP Tunnels.

**2026-07-22, version 0.113.0.** Managed Agents received model effort, initial session events and threads delta streaming. Delta streaming therefore arrived in two parts, for events in 0.109.0 and for threads in 0.113.0.

A follow-up to dreaming came in August. On 2026-08-13, version 0.117.0 gave dream creation an `output_behavior` option. With it, a dream either updates its input memory store in place or creates a new memory store.

A project on 0.110.0 had the memory beta header but neither dreaming nor MCP Tunnels. Upgrading to 0.112.0 added both of those, 0.113.0 added model effort, and 0.117.0 added the choice of where a dream's output goes.